# Timeline: Porting Bun from Zig to Rust with Claude Code Dynamic Workflows

Anthropic's May 28, 2026 announcement of dynamic workflows, a Claude Code feature that runs many subagents in parallel, gave the rewrite of Bun as an example of the feature at scale. Jarred Sumner used a series of workflows to move Bun from Zig to Rust.

**First workflow.** It mapped the right Rust lifetime for every struct field in the Zig codebase.

**Next workflow.** It wrote every `.rs` file as a behavior-identical port of its `.zig` counterpart. Hundreds of agents worked in parallel, and each file had two reviewers.

**Fix loop.** This stage drove the build and the test suite until both ran clean.

**Merge.** Eleven days passed from first commit to merge. Anthropic reported roughly 750,000 lines of Rust and 99.8% of the existing test suite passing.

**After the port landed.** An overnight workflow addressed unnecessary data copies and opened a PR (pull request) for each one for final review.

**Status on the announcement date.** The port was not yet in production.

The project belongs to a category that Anthropic lists among the uses of dynamic workflows: large migrations and modernization efforts, covering framework swaps, API deprecations, and language ports that span thousands of files end-to-end. Dynamic workflows are built for parallel work that can extend into hours and days. They save progress during a run, which lets an interrupted job resume from where it stopped, and they coordinate outside the conversation, which according to Anthropic keeps the plan on track however large the task becomes.